"So I have to write the login page and hand out tokens too?" asks a backend engineer who is protecting her team's inventory server, a Model Context Protocol (MCP) server reached over HTTP.

She doesn't have to put that job in the MCP server's role. MCP authorization, which follows OAuth 2.1, divides the work among three parties:

- The **MCP server** is an OAuth resource server. In this role it validates access tokens and doesn't issue them.
- The **MCP client** is an OAuth client that acts on behalf of a user.
- The **authorization server** authenticates the user and issues tokens for the MCP server.

The authorization server can be a separate service, or it can be hosted together with the MCP server. Either way, her inventory code is responsible for validating the tokens that arrive, while logging users in and issuing tokens belongs to the authorization server.